A long inventory of offices, VPNs, and CI systems doesn't have to be entered one address at a time. Put commas between the addresses or ranges, press Enter, and they are added together. Keep the total in view as you go, since the cap is 1,000 entries for the whole list. Both rules apply to the IP allowlist, a beta feature of Claude Platform and Claude Enterprise organizations that denies covered requests from unlisted addresses.